**Hold off on the key ring until Claude is ready**

Creating key rings and keys in Google Cloud KMS is premature while the Claude organization still lacks Anthropic's approval for Access Transparency or has the Compliance API switched off. The encryption feature also has to be enabled for the organization. Claude Enterprise admins should additionally learn which features will change or become unavailable once a customer's key is in use. The feature that these checks prepare for is customer-managed encryption keys, abbreviated CMEK.